**I figured I'd just pass an Anthropic API key to read my Managed Agents memory store on Amazon Bedrock. How does curl authenticate there?**

Anthropic's curl example for the beta Retrieve a Memory Store endpoint on Amazon Bedrock uses AWS credentials with SigV4, the AWS request-signing scheme, and no Anthropic API key appears in it. Three pieces are involved:

```bash
--aws-sigv4 "aws:amz:$AWS_REGION:bedrock" \
--user "$AWS_ACCESS_KEY_ID:$AWS_SECRET_ACCESS_KEY" \
-H "x-amz-security-token: $AWS_SESSION_TOKEN"
```

The `--aws-sigv4` option names your Region and `bedrock`. The `--user` option supplies your access key ID and secret access key, joined by a colon. The `x-amz-security-token` header carries the AWS session token. Add these to a `GET` request for `/anthropic/v1/memory_stores/{memory_store_id}`.